Claude Platform's Admin API, the programmatic interface for administering an organization, operates on five groups of resources:

- Organization members and their roles
- Organization invites
- Workspaces and their members
- API keys
- Service accounts, federation issuers and federation rules

The last group has a stricter credential requirement, since only an access token with the `org:admin` scope can manage it.